**`api_key` and `ANTHROPIC_API_KEY`**

The `api_key` parameter passes an Anthropic API key directly when the Anthropic client is created. The `ANTHROPIC_API_KEY` environment variable is the other option: when no key is passed at creation, the client uses that variable by default. These two methods appear in the evaluation output of the Claude Cookbook's Retrieval Augmented Generation guide (July 2, 2024), where one answer that was graded correct showed code examples in both Python and TypeScript.